**The 28×28 patch: the unit of Claude vision input cost**

The 28×28 patch is the approximate unit by which Claude vision inputs, both images and PDFs, are tokenized: roughly one token for each patch of pixel area. Cost therefore follows resolution, not how much information the picture holds. The lever is to downscale before sending, down to what the task needs. A safe default is 1280×720, which caps an image near 1,200 tokens. These numbers reflect the current formula, which should be verified in the Claude Vision documentation.